While building an internal report, a business systems analyst gave each attachment a single slot for the conversation it came from, and then found a file that seemed to belong to several conversations. That is expected in the Claude Compliance API. One file can be referenced by multiple messages, and by messages across multiple chats, so its metadata records both links as lists:

```
claude_chat_ids: array of string
message_ids: array of string
```

`claude_chat_ids` holds the chats that the file is attached to, and `message_ids` holds the IDs of the chat messages that it is attached to. Both arrive in the response to `GET /v1/compliance/apps/chats/files/{claude_file_id}`. His report should loop over each array instead of assuming that a file has exactly one chat or one message.